A delivery error during OpenTelemetry API tracing on Claude Platform raises related questions: what are the delivery rules, and which limits apply? The same page that answers those also explains how to add a destination, how workspace selection works and how `traceparent` is propagated. It is the API tracing page at `https://platform.claude.com/docs/en/manage-claude/opentelemetry/api.md`.